Ten minutes of setup yields a working practice profile, and a month of use yields one that reads as if the student wrote it themselves. These two timeframes are the claim that Anthropic's law-student plugin makes to students about their profile, the configuration file produced by the setup interview. They appear at the end of the note "Your practice profile learns," which closes the cold-start-interview skill in the claude-for-legal GitHub repository.